"Supplementary context (if available)" is item 6 of the extraction prompt that Claude Opus 5.5 produced in the Claude Cookbook recipe "Using Haiku as a sub-agent" (March 13, 2024). It asks each Claude Haiku 5.5 sub-agent for four extras when the earnings document contains them: gross margin for Products, Services and in total, with percentages; forward-looking commentary or guidance about upcoming net sales; notable product or service launches during the quarter; and sequential, quarter-over-quarter comparisons stated by the document itself.